The Job Post Structure Guide, a reference file in the job-post-builder skill of Anthropic's Small Business plugin, sets a length target among its writing principles. It calls 400–700 words the sweet spot for a job post. It also marks the two extremes: according to the guide, a post under 300 words feels thin, and one over 900 words loses candidates.